Updating the `anthropic` requirement is not the whole dependency review in a 0.x to 1.x upgrade of the Python SDK. A second package may be pinned next to it, and a literal search needs both the hyphen and the underscore form to catch it: `httpx-aiohttp` and `httpx_aiohttp`. Version 1.x includes the aiohttp transport, so a project that pinned the package solely for `DefaultAioHttpClient()` can drop it.